**Exporting Code Review costs**

To see what Code Review has cost for each repository, an admin can export the figures as a CSV file at daily, weekly or monthly granularity. The file may be limited to a single repository or a single GitHub organization, or it may include everything. This export arrived in the November 12, 2026 release of Claude Code (2.1.323) as the Download CSV button in Code Review admin settings.